Long-running agent work sometimes needs to pause, pick up again cleanly, and be inspected step by step once it is over. Anthropic supports this by keeping each run's outputs, sandbox state, and complete event history on the server side. Every such run joins one agent configuration to one execution environment and is given an isolated sandbox instance of its own. Because the agent and the environment need to be defined only once, many runs can share them. In Claude Managed Agents, these runs are called sessions.